Some days the users of a film production company's internal tool upload a single crew agreement, and other days they drop in a folder of eighty. The TypeScript developer wants one agent that handles a lone document directly and spreads the folder across helpers, and she needs wording that draws that line.

Dynamic workflows in Claude Managed Agents (beta) fit: the agent writes a workflow and starts a run of many agents when its system prompt says the task calls for one. This contract-review prompt covers the role, the trigger and the exception:

```typescript
const agent = await client.beta.agents.create({
  name: "Contract Reviewer",
  model: "claude-opus-5-6",
  system: "You review contracts. When you're asked to review more than a few contracts, start a workflow run that reads them in parallel and combines the findings. Review one or two contracts yourself, without a run.",
  multiagent: { type: "multiagent_20261001", workflows: { type: "enabled" } },
});
```

The final sentence keeps small requests out of runs, which matters because every agent in a run uses tokens.